On Claude Platform, Workload Identity Federation lets a workload authenticate without a long-lived key. It applies when the workload has an identity provider, and in that case it is what should take over from a legacy workspace key, the older Developer API key type that is tied to no person or service account. Workloads without an identity provider follow other paths: CLI sign-in for code on your own computer, and a personal or service account key for everything else.